**`ToolDefinition` in the Rust MCP client**

`ToolDefinition` is the struct that `mcp-client-rust`, the Model Context Protocol (MCP) tutorial chatbot client written in Rust, uses to describe a tool the way Anthropic's Messages API declares one. Each value is converted from a tool advertised by an MCP server. It has three fields: `name` is a `String`, `description` is an `Option<String>` that serde leaves out of the JSON when it is `None`, and `input_schema` is a raw `serde_json::Value`.

```rust
#[derive(Serialize, Clone)]
struct ToolDefinition {
    name: String,
    #[serde(skip_serializing_if = "Option::is_none")]
    description: Option<String>,
    input_schema: Value,
}
```